Two engineers on a home-renovation estimating tool disagree. One wants quick clarifying turns handled by an older Claude model; the other noticed that those turns ignore the careful cost reasoning that the newer model did a moment before, and wants a code fix.

No change to the history recovers that reasoning. Under preserved thinking on the Claude API, a model that cannot read `thinking` blocks produced by another model yields `model_binding_mismatch`, and the team has a routing trade-off with two options:

1. Pin each conversation to the model that produced its thinking blocks, so that the reasoning stays in use.
2. Keep the routing and accept that the older model's turns run without the newer model's reasoning.

With either option, each model receives the same `messages` (minus `role: "system"` messages for a model that rejects them), and the loss is reported as reasoning lost by routing.